Prompt caching reads on Claude Opus 4.6 are billed at 10% of the base input price, which works out to $0.50 per million tokens against a $5 base. Other Claude models can use a smaller share. The rate is 5% on Claude Opus 5.6, Claude Opus 5.5, Claude Sonnet 5.6, and Claude Sonnet 5.5. It drops to 2.5% on Claude Fable 5.2, Claude Mythos 5.2, Claude Fable 5.1, and Claude Mythos 5.1.